**Code review: a script that calls a tool from the container**

With programmatic tool calling on the Claude API, Claude writes Python, runs it in a sandboxed code execution container, and calls your tools as functions. A teammate sketched what such a script would look like for a tool named `query_database`, which takes a `sql` argument and returns rows as JSON:

```python
rows = query_database(sql="<sql>")
print(rows[0])
```

The sketch gets the calling convention wrong in three ways.

**Missing `await`.** Tools that allow a code execution caller appear in Claude's code as async Python functions. The code awaits them with top-level `await`.

**Wrong argument style.** Each function accepts a single dict of arguments, so the call should pass `{"sql": "<sql>"}`.

**Wrong return type.** The function gives back a string, namely the text of the `tool_result` that your application sends. Indexing into it yields a character. Code that needs structured data has to parse it.

The corrected line is:

```python
rows = json.loads(await query_database({"sql": "<sql>"}))
```

Because the functions are async, independent queries can run in parallel with `asyncio.gather`:

```python
west, east = await asyncio.gather(
    query_database({"sql": "<west sql>"}),
    query_database({"sql": "<east sql>"}),
)
print(len(json.loads(west)), len(json.loads(east)))
```

A script like this may hold multiple tool calls together with preprocessing and post-processing logic. The strings in `west` and `east` are intermediate results and are not loaded into Claude's context window. Claude receives the final output after all code execution has completed.